Thousands of scanned family photos have left a genealogy app's host with no free space. It runs self-hosted Claude Managed Agents on Docker Compose, where session volumes share a disk with PostgreSQL, so one volume has to go.

List disk usage and choose a session that's no longer needed. Session volumes are named `<project>-ws-<session-id>`. Then locate the session's container:

```bash
docker system df -v
docker ps --filter label=cma-server.session=<session-id>
```

Stop that container with `docker stop`, which removes it as well. Repeat for any session that is currently filling the disk. If some scans matter, copy them to another disk now, because the next command deletes the volume's files permanently:

```bash
docker volume rm <volume-name>
```

Restarting the database comes after this.